Cleanup day at a company that captions drone survey photos: a developer sees two identities listed for the same app, one from last spring and one that appeared during this week's setup. She is about to point production at the recent one.

The older one is the right choice here, because it's the one that Anthropic approved. The whole-application path of Enterprise Frontier Safeguards (EFS) on Claude Platform requires one user profile approved for the entire application. When a profile already has that approval, it stays in service, even if setup produces another.

So the `anthropic-user-profile-id` header keeps carrying last spring's ID, through the workspace with EFS on. The approved profile remains limited to the key and bucket that her company holds.